**Choosing how to start Redis for the Zoom plugin's S2S OAuth example**

The Zoom plugin, a partner-built plugin in anthropics/knowledge-work-plugins, offers a Server-to-Server OAuth example named "S2S OAuth with Redis Caching (Production Pattern)" in its oauth skill. The Express app in it depends on Redis for token management. The Zoom access token is cached under a TTL (time to live), Redis's TTL-based expiration cleans up the old entry, and the token auto-refreshes when that TTL expires. No manual refresh logic is needed. The example shows two ways to get Redis running.

**To test the app, start each piece by hand.** The testing instructions run Redis in a container, launch the app with npm and then call the users endpoint:

```bash
docker run -d -p 6379:6379 redis
npm start
API_BASE_URL="http://YOUR_API_HOST:8080"
curl "$API_BASE_URL/api/users"
```

**To deploy with Docker, use the Compose file.** The example's `docker-compose.yml`, version '3.8', defines both parts as services:

- The `redis` service uses the image `redis:7-alpine` on port 6379.
- The `app` service is built from `.`, is exposed on port 8080 and names `redis` under `depends_on`.

Compose hands the `app` service `ZOOM_ACCOUNT_ID`, `ZOOM_CLIENT_ID` and `ZOOM_CLIENT_SECRET` from the environment, and it sets `REDIS_URL=redis://redis:6379`.

**What differs.** The test command names the image simply as `redis`, while Compose specifies `redis:7-alpine`. Both use port 6379 for Redis and port 8080 for the app.